**Adding your own entry to the Claude Code model picker**

*The model I want isn't in the list when I run `/model` in Claude Code. Can I add an entry myself and give it a readable label?*

Set the `ANTHROPIC_CUSTOM_MODEL_OPTION` environment variable. Claude Code 2.1.78, released March 17, 2026, introduced it to add a custom entry to the `/model` picker. Two optional variables control the display, formed by adding the suffixes `_NAME` and `_DESCRIPTION`:

```
ANTHROPIC_CUSTOM_MODEL_OPTION
ANTHROPIC_CUSTOM_MODEL_OPTION_NAME
ANTHROPIC_CUSTOM_MODEL_OPTION_DESCRIPTION
```

The first variable creates the entry. The other two supply the name and description for display, and you can leave them unset if you don't need a custom label.